**From a reported vulnerability to a patch**

Lucía, a junior developer at a ticketing company, has been assigned one security issue. Her habit is to paste the description into a notes file, hunt through the code for the cause, and write the patch from scratch.

Claude Security, available in beta for Enterprise plans, offers a shorter route from a finding, which is a reported vulnerability, to a patch. Clicking "Fix" on the finding opens Claude Code to fix that specific vulnerability. The route differs when Claude Code in the cloud isn't available to her: in that case she copies a prompt into her own Claude Code and works from there. Either way the work targets the one finding she chose. Claude Security's patches are suggestions for human review, so Lucía reads the proposed change before it goes in.